**Describing a numeric distribution: shape, center, spread, outliers, bounds**

The statistical-analysis skill in Anthropic's Data Analyst plugin instructs Claude to characterize every numeric distribution it analyzes along five dimensions. Shape comes first in the list, with six named possibilities: normal, right-skewed, left-skewed, bimodal, uniform and heavy-tailed. Center is given as the mean, the median and the gap between them. Spread is given as a standard deviation or an IQR. Outliers are described by how many there are and how extreme they are. Bounds record whether the data has a natural floor, such as zero, or a natural ceiling, such as 100%.

The right measure of center depends on the data. For a symmetric distribution with no outliers the skill chooses the mean, which it calls the most efficient estimator. A skewed distribution calls for the median, because the median is robust to outliers. Categorical or ordinal data gets the mode, the only option for non-numeric values. When data is highly skewed and has outliers, revenue per user being the skill's example, both median and mean are reported, since the gap between them shows the skew.

Spread has four measures. Standard deviation tells how far values typically fall from the mean and suits normally distributed data. The interquartile range (IQR) is the distance from p25 to p75, the first and third quartiles; it is robust to outliers and suits skewed data. The coefficient of variation (CV), computed as StdDev / Mean, compares variability across metrics that have different scales. Range, the maximum minus the minimum, is sensitive to outliers but gives a quick sense of the data's extent.